**Cloud environment: required for memory stores on two platforms**

A cloud environment is the Claude Managed Agents (beta) option in which Anthropic runs a fresh Linux container for each session and mounts memory stores at `/mnt/memory/`. On Claude Platform on AWS and Claude Models on Google Cloud (Anthropic managed), it is also the only option that works with memory stores. Sessions in a self-hosted sandbox, where tools run on your own infrastructure, cannot use them on those two platforms. An agent there that relies on memory stores must therefore run its sessions in a cloud environment.